**`BetaBrowserRefTarget` (Claude API beta browser toolset)**

`BetaBrowserRefTarget` identifies an element on a web page for actions in the Claude API's beta browser toolset. It has `type: "ref"` and a `ref` string, such as "ref_7", which a prior `read_page` or `find` result returned. Each reference is scoped to the tab that produced it, and it becomes stale after navigation or a major re-render.

```json
{ "type": "ref", "ref": "ref_7" }
```